Some requests may never appear under the record of Anthropic personnel access, for the whole time they're retained, when a company converts a traffic-carrying Claude Platform workspace instead of making a new one. That record is Access Transparency, which turns on along with Enterprise Frontier Safeguards (EFS). Converting is still possible. It follows its own procedure, the one for existing workspaces and Legacy Zero Data Retention (ZDR).